Competitor ads research, conversion tracking audits and campaign performance each have a tool named for them in one paid search plugin on the Claude marketplace: `competitor_ads_research`, `audit_conversion_tracking` and `get_campaign_performance`. Three more tools carry the names of Google products: `google_analytics`, `google_search_console` and `google_tag_manager`. All six belong to Adspirer Search Ads.